**Q: What is Ontora? It showed up while I was browsing the Claude marketplace.**

Ontora is a connector listed in the Claude marketplace, at claude.com/marketplace/plugins/ontora. Its listing describes Ontora as a way for companies to understand how work gets done, uncover bottlenecks and improve processes. The method, according to the listing, is gathering knowledge from a company's own employees through AI-led conversations. The listing's one-line summary reads: "Understand how your company works, uncover bottlenecks, and improve processes with knowledge from your team." Once the connector is added, Claude can be used both to ask questions about the organization and to organize the employee interviews.